`ttl`, short for time to live, is a field inside the `cache_control` marker used for prompt caching in the Claude API. Setting it to `"1h"` gives a 1-hour cache TTL. The field sits next to `"type": "ephemeral"`, which stays in the marker. Here it appears in JSON on a system text block:

```json
{"type": "text", "text": "<large shared prompt...>", "cache_control": {"type": "ephemeral", "ttl": "1h"}}
```